**What an MCP client does with a link sent by a server**

A Model Context Protocol (MCP) server may want the user to visit a web address, for example to complete third-party OAuth authorization. The client does not fetch that address automatically. It first displays the entire URL, then asks for the user's explicit consent, and opens the link only after that consent is given. These rules belong to URL mode, one of the two modes of elicitation (the other is form mode), which is MCP's way for servers to request user input in protocol version `2026-07-28`.